To control Google Chrome programmatically, one extension for Claude works through the AppleScript API (application programming interface) that Chrome provides. With the browser controlled in this way, Claude can handle tab management, navigation, page content reading and browser automation. The extension that takes this AppleScript approach is Control Chrome, found in the Claude plugin marketplace.